**What to read first for the Zoom Video SDK for Windows**

Someone starting out with the Zoom Video SDK for Windows is advised to learn the general shape of the SDK first, through the SDK Architecture Pattern guide and its universal 3-step pattern that applies to any feature. Joining a session comes second, in the Session Join Pattern. The third stop, the Windows Message Loop guide, is flagged as critical because it addresses callbacks not firing. Last is Video Rendering, on showing video with the Canvas API. This reading order is the recommendation of the Zoom plugin's `video-sdk/windows` skill in Anthropic's `knowledge-work-plugins` repository.